Text scrolls onto a lab kiosk word by word as a makerspace safety assistant answers. Its builder assumes that switching to a backup model after a declined question means closing the stream and opening another.

Client-side fallback, a beta SDK middleware for the Messages API, avoids that: it adds the fallback model's events to the stream that is already open. In Python he streams as usual and reads the serving model from the final message. `BetaFallbackState` keeps the conversation on the model that took over.

```python
from anthropic import Anthropic, BetaFallbackState, BetaRefusalFallbackMiddleware

client = Anthropic(
    middleware=[BetaRefusalFallbackMiddleware([{"model": "claude-opus-4-8"}])],
)
state = BetaFallbackState()

with (
    state,
    client.beta.messages.stream(
        model="claude-opus-5-5",
        max_tokens=1024,
        messages=[{"role": "user", "content": "How do I ventilate a laser cutter?"}],
    ) as stream,
):
    for text in stream.text_stream:
        print(text, end="", flush=True)
    response = stream.get_final_message()
print("\nServed by", response.model)
```

Some refusals aren't retried in a stream, so the kiosk must still check the stop reason.